Members of a Claude for Government organization may see Claude Desktop ask them to restart after an administrator saves a setting. The app looks for updates both when it starts and while it is running, and it makes the request only for changes that require one. Because Claude Desktop does this checking itself, an administrator has nothing to push after saving on the Config page.